**When Claude archives a Claude Desktop session without asking**

If Claude archived one of your other Code tab sessions in Claude Desktop and you were never prompted, check the permission mode. Auto mode and Bypass permissions mode both allow archiving with no confirmation. Changing the mode to Manual means you are asked first, and the request arrives as an approval card.